No separate skill installation is required to use a workflow agent such as the GL Reconciler or Pitch Agent, because each agent's plugin already carries the skills it draws on. Adjustment is still expected afterward: Anthropic's README says "They're starting points," and suggests a firm adapt prompts, skills and connectors to its own way of working. These self-contained agents, whose names describe their workflows, are part of Claude for Financial Services in `anthropics/financial-services`.